**Is middleware on the Messages API still a preview feature?**

*My team lead doesn't want beta features in this service, and he believes Anthropic SDK middleware is one. We only call the Messages API, from several clouds.*

For the Messages API, the status is Available, not beta. Middleware (also called an interceptor) lets your code run around each request the SDK sends, and it works with all models on every one of these platforms:

- Claude API
- Claude Platform on AWS
- Claude Models on Google Cloud (Anthropic managed)
- Claude Models on Google Cloud (Google managed)
- Amazon Bedrock
- Amazon Bedrock (bedrock-runtime)
- Microsoft Foundry

Your lead may be thinking of Managed Agents, where middleware support does carry the Beta status.